A backend developer runs into her usage limit while refactoring with Claude Code in the terminal. She knows that her account was offered a free refill, but nothing in the terminal or her IDE lets her claim it.

The refill is a limit reset, an offer given occasionally to eligible Claude plans, and its "Reset for free" button isn't currently available in Claude Code in the terminal or IDE. She needs to switch to Claude in a browser, Claude Desktop or the mobile apps. There she opens Settings > Usage, clicks "Reset for free" in the Limit resets section, and confirms. Usage limits are shared across her Claude account, so whatever the reset restores also applies in Claude Code when she returns to the terminal. The reset can't be undone after use.